The m5-onboard skill in Anthropic's cwc-makers plugin gives Claude a per-OS command for installing Python when it is missing:

```bash
# Windows
winget install -e --id Python.Python.3.13 --silent --accept-source-agreements --accept-package-agreements
# macOS
brew install python@3.13
# Debian/Ubuntu
sudo apt-get update && sudo apt-get install -y python3 python3-pip
# Fedora
sudo dnf install -y python3 python3-pip
# Arch
sudo pacman -S --noconfirm python python-pip
```

If Windows cannot find `python` afterwards, the terminal must be reopened, because PATH updates only in new shells. On macOS, Python 3 is usually already at `/usr/bin/python3`, and Claude is told to install Homebrew itself only if the user confirms.